**Will exponential backoff get me past `request_too_large` on the Claude API?**

It won't, because HTTP 413 `request_too_large` is not retryable. The error means that the request body is over the maximum size or that the image data is too large, and resending the same payload changes neither. Shrink the input instead. Truncate the conversation history, compress or resize the images, or split a large document into chunks. Which one helps depends on what is taking up the space in your request. Note that a prompt exceeding the model's context window is a separate failure: it comes back as a 400 `invalid_request_error` with `prompt is too long`, not a 413.